Admin API keys manage and report on organizations run in the Claude Console (`platform.claude.com`) or Claude Enterprise (`claude.ai`), but two cloud platforms call for something else. On Claude Platform on AWS, and on Claude Models on Google Cloud (Anthropic managed), use the credentials of that platform in place of an Admin API key.